**Refused tool calls that send work to another environment**

A self-hosted Claude Code session may try to start a session in an Anthropic-hosted environment by calling one of its built-in tools and have Anthropic turn the call down. The refusal covers some of the built-in session tool calls that would move work outside the environment where the session runs. Account for this behavior before you put sessions behind the self-hosted Agent Proxy, the public beta proxy that you run in your own network.